An intern setting up her first work laptop pasted a whole web address into the setting that identifies her team's Azure resource. When she sends her first message in the terminal, the value is rejected.

In Claude Code on Microsoft Foundry, `ANTHROPIC_FOUNDRY_RESOURCE` must hold the resource name alone, such as `my-resource`. Claude Code refuses a URL or a host name in that variable, and the refusal comes when a message is sent. The fix is to cut the value down to the name:

```bash
export ANTHROPIC_FOUNDRY_RESOURCE=my-resource
```

If she prefers to supply a full address, a different variable accepts it as the alternative:

```bash
export ANTHROPIC_FOUNDRY_BASE_URL=https://my-resource.services.ai.azure.com/anthropic
```

Either way, `CLAUDE_CODE_USE_FOUNDRY=1` also has to be set to enable the Microsoft Foundry integration.